The IAM role behind assumed-role access to Claude in Amazon Bedrock (`bedrock-mantle`) has two policies. Its trust policy names the identity provider, which can be SAML, OIDC or AWS Identity Center. Its permissions policy grants `bedrock-mantle:CreateInference` only on the model ARNs that are allowed. A developer authenticates through the corporate identity provider and assumes the role, and AWS STS then issues temporary credentials for signing requests. The session lasts 12 hours at most.